**Q: Did the Claude 4 Invite Sweepstakes pick winners in one big draw at the end, or reward whoever referred the most people?**

Neither. The Official Rules of Anthropic's Claude 4 Invite Sweepstakes called for a random drawing from among all eligible entries received, selecting 5 winners every day for 10 days. The drawings were scheduled to start on or about May 27, 2025, while the entry period (May 22 to June 4, 2025) was still open. Referring more people added entries to the pool, up to 100 per user, but selection was random, and each person could win only one prize.